Files inside a member's personal-marketplace plugin can be obtained through the API even when claude.ai's admin settings do not display them. No special extra scope is involved: a key with `read:plugins`, with `read:org_audit`, or with `read:compliance_org_data` (the last one only while the Compliance API is enabled) is enough. The operation that serves these files to Claude Enterprise organizations is Download Plugin Version Archive, `GET /v1/organizations/plugins/{plugin_id}/versions/{version}/content`, in Anthropic's Plugins API.